Gather three things before escalating a PingOne or PingFederate login problem with Claude: screenshots of your attribute mappings, the affected person's email and your organization's domain. Escalation fits four situations in an Enterprise or Console organization using SCIM: an out-of-seats error while contracted seats remain, leftover rogue free orgs or wrong-email ghost accounts, a need to confirm which email Claude stored at provisioning, or access failures even though SCIM and SSO attributes look the same. Send these details to Claude's Support team.